**Q: I've tried the usual fixes for my Claude Code install and I'm about to contact support. Is there some way to collect the technical details for them?**

Run the `claude doctor` command:

```bash
claude doctor
```

It prints a diagnostic report for Claude Code that you can attach to your support ticket. Where you run it matters: use your normal shell prompt, not the inside of a Claude session. If you currently have a session open, leave it or open another terminal first. Claude Code's troubleshooting guide also has the full list of known issues.